# Timeline: how an old repository name changes meaning in a Claude Tag Bundle

A Bundle in the Claude Tag API (beta, Claude Enterprise organizations only) grants GitHub access through a write access list and a read-only list. It stores each repository's name as of the last change to the list that holds it. This timeline follows `acme/web` in the write access list and assumes that the caller is allowed to add whatever now uses the name.

**Week 1.** `acme/web` is renamed `acme/web-old`, and a new repository takes `acme/web`. Sending `["acme/web", "acme/web-old"]` is accepted because the current name travels with the former one. Both repositories are granted.

**Week 1, another path.** Someone changes the list after the rename, so the Bundle stores `acme/web-old`. Sending `["acme/web"]` is now accepted. The new repository gains access, and the renamed one, left out, is removed.

**Week 2.** A repository goes from `acme/a` to `acme/b` to `acme/c` with no stored-name update in between. If another repository takes `acme/b`, that middle name is accepted.

**Week 3.** `acme/docs` is deleted or transferred, and another repository takes its name. The name passes and grants the newcomer.

**Week 4.** The GitHub organization is renamed, and another connected organization takes `acme`. The entry `acme/*` now grants that organization and removes the renamed one if it was left out.

Updates that add an entry also face caps: access in 32 GitHub organizations and personal accounts, and in each one 5,000 individually named write-access repositories and 5,000 read-only repositories. These counts include access that the lists don't show. Exceeding one returns `400` with `repository_limit_exceeded`.